**Why won't ExtraHeaders compile on AnthropicClient?**

*I wrote `new AnthropicClient { ExtraHeaders = ... }` and the C# compiler rejects it. Surely an object initializer should work here?*

That form doesn't compile in the Claude C# SDK. `ExtraHeaders`, the setting that adds headers to every request, is set through `ClientOptions`. Build the options and hand them to the constructor:

```csharp
AnthropicClient client = new(new ClientOptions
{
    ExtraHeaders = new Dictionary<string, string> { ["anthropic-workspace-id"] = "wrkspc_..." },
});
```

Include `using Anthropic.Core;` in the file. When a client already exists, the other route is `client.WithOptions(options => options with { ExtraHeaders = ... })`, which produces a copy carrying the new headers and leaves the first client alone.